# The life of a Claude Tag channel under Terraform, stage by stage

This sequence follows one Slack channel managed with `anthropic_beta_claude_tag_slack_channel`, a resource of the Anthropic Terraform provider, which is in public beta.

**Setup.** The channel is set up for Claude Tag. The read-only `created_at` holds the time of that event by whichever route it happened, and the value does not change for as long as the channel's `id` stays the same.

**Everyday edits.** Changes go through `settings`, the argument that holds the channel's own settings. When `enabled`, `instructions`, `model`, `environment_id` or `guest_policy` is left out, Terraform clears it and it is inherited. `reply_mode`, the setting for how Claude takes part in the channel, does not follow that rule and retains its current value when omitted. The read-only `sources` attribute tells, setting by setting, which settings level the value in `settings` comes from.

**An edit to handle carefully.** Dropping `enabled` from the configuration can flip Claude's state in either direction, on where it had been off or off where it had been on. The documentation's advice is to set `enabled` to the wanted value.

**Preparing for removal.** Terraform refuses to destroy or replace the resource while `deletion_protection` has its default of `true`. An apply with `deletion_protection = false` has to come first, and it must be joined by `enabled = false` if Claude is on in the channel.

**Removal.** Destroying the resource takes the channel out of Claude Tag, and the sessions and memory it had before go with it.